**Q: I'm new to rulemaking work and worried about missing comment windows. How does the regulatory-legal plugin keep track of them?**

The tool for this is `/regulatory-legal:comments`, a comment-period calendar that logs deadlines and surfaces decisions when a comment window opens. It is set up during `/regulatory-legal:cold-start-interview`, the first-run skill of the regulatory-legal plugin in Anthropic's claude-for-legal repository. When a proposed rule (NPRM) appears from a regulator on your watchlist, its comment deadline is logged automatically. The interview also asks whether you want these flagged so you can decide whether to file a comment. Say yes and the comment-tracker is enabled, and the default owner for comment decisions is recorded in the config.